**Observing work in progress: Claude Code 2.1.97 and 2.1.98**

An agentic coding tool runs scripts, subagents, hooks and shell commands, and much of that activity happens outside the main conversation. Claude Code versions 2.1.97 and 2.1.98 added several ways to see it.

For background scripts, version 2.1.98 introduced the Monitor tool, which streams events from them. For subagents, the `/agents` command changed in two stages. Version 2.1.97 placed a `● N running` indicator beside each agent type that has live subagent instances. Version 2.1.98 then reorganized the command into tabs: Running lists live subagents, and Library gained the actions Run agent and View running instance.

Tracing reaches into child processes through a W3C environment variable named `TRACEPARENT`. The changelog for both versions states that Bash tool subprocesses receive it when OTEL (OpenTelemetry) tracing is enabled. As a result, a span created by a child process is correctly parented to Claude Code's trace tree.

The status line is produced by a command that takes JSON input. The `refreshInterval` setting, added in 2.1.97, re-runs that command every N seconds. Its input also gained `workspace.git_worktree`, listed under both versions, which is set when the current directory lies inside a linked git worktree.

Failures became easier to read as well. In 2.1.98, a hook error shown in the transcript includes the first line of stderr, so self-diagnosis does not require `--debug`. The same version let `/reload-plugins` pick up plugin-provided skills without a restart.